A hotel chain's concierge bot shows Claude's replies word by word, using a generic server-sent events reader written for the Claude API. The infrastructure team plans to repoint that reader at Amazon Bedrock's `bedrock-runtime` endpoint and expects only a URL change.

Claude message streaming is a stable feature on `bedrock-runtime`, but that endpoint does not stream plain server-sent events. A reader built for plain SSE therefore can't be assumed to carry over, and the migration plan has to account for that part of the code.

Streaming is also stable on the other platforms that the team might consider: the Claude API, Amazon Bedrock, Claude Platform on AWS, Microsoft Foundry, and Claude Models on Google Cloud in both its Anthropic managed and Google managed forms. The note about plain server-sent events is attached to the `bedrock-runtime` endpoint.